**After a signature failure, `axt-verify` printed a key hash I can't find among Anthropic's published key fingerprints. Probably a new key, so I just upgrade?**

No. An unlisted hash is a security finding. For the Access Transparency transparency log (in beta), upgrading fixes one case only. Find the ECDSA key listed as signing on the run date (on a planned switch date, old or new, whichever the checkpoint names). If the checkpoint carries that key's 8-hex-digit hash and `axt-verify` prints a different ECDSA key as trusted, install the release carrying the signing key.

Report everything else. Checkpoints signed from February 5, 2027 also show the ML-DSA-65 key's hash, which never explains the failure unless your release has that key built in.